Your streamed JSON answer breaks off with a refusal, and no other model picks it up although `fallbacks` is set. On the Claude API, if the requested model or a fallback model is later than Claude 5.5, this is expected: text had already been delivered on a request with a JSON output format. A refusal that truncates a strict tool call ends the same way. Both outcomes are specific to streaming, and they are limits of the server-side fallback beta when combined with structured outputs or strict tool use.